An ad agency maintains a "brand checker" agent and wants its campaign report to say which checks came from that agent and which from helpers created on the spot. The report covers a workflow run in Claude Managed Agents (beta): an execution of a program the session's agent writes, with each agent in its own session thread.

Each thread's `agent` field shows the agent it runs. If the brand checker is listed in the `predefined_agents` list of `workflows` in the `multiagent` block, its thread's `agent` has that agent's `id` and `version`. The thread of a listed subagent shows them too. An agent that the workflow defines, called an inline agent, has `type` `inline` and no `id` or `version`.

The report prints `id` and `version` when present and marks inline threads as workflow-defined.